"Put the soundcheck on the calendar, and once that's confirmed add the load-out." A touring band's manager types this into an app that sends exactly two requests: the question, then one follow-up with the outcome. The soundcheck appears, and the load-out never does.

A fixed pair of requests assumes that Claude calls a tool exactly once. Real tasks often need more: `claude-opus-5-6` might create an event, read the confirmation and then create another. Whenever that is possible, the right structure on the Claude API is an agentic loop, which runs the requested tool, returns its result and asks again until no more tools are requested. In the Python SDK the condition is:

```python
while response.stop_reason == "tool_use":
```

Depending on how the model divides the work, the body might execute once or several times. The app's code needs no advance count, because `stop_reason` on each response decides whether another pass happens.